An organization's EU AI Act role for a system, such as deployer or provider, can change when the system is substantially modified. For that reason, any modification that goes beyond configuration is meant to trigger a prompt from Claude asking the user to run the classification again with this command:

```
/ai-inventory classify
```

Anthropic's claude-for-legal repository sets this requirement as the "Flag substantial modification" guardrail of the `/ai-inventory` skill in its ai-governance-legal plugin.